Enterprise Managed Auth (EMA) is a feature for Claude connectors, available on Claude Team and Enterprise plans. It lets an organization connect its users to a developer's MCP server without sending each person through an OAuth consent screen. An administrator sets it up, and from then on Claude connects the organization's users to the connector automatically. Claude's name for the feature is auto-connect.